**Decision guide: offers and emails with Shopify Sales & CRO Skills - Automations.app**

A Shopify merchant planning a promotion faces separate questions about price and about messaging. The Claude plugin Shopify Sales & CRO Skills - Automations.app (CRO means conversion rate optimization) assigns them to different skills, according to its marketplace listing.

**If the question is which offer to run, or whether to run one,** choose `shopify-discount-profit-calculator`. Percentage coupons, free shipping thresholds and bundles are the offer types that it handles, and "no offer" is an option as well. The skill works out break-even conversion and contribution profit, compares expected orders, and checks discount stacking.

**If the need is a promotional or repeat-purchase email campaign,** choose `shopify-email-campaigns`. The campaigns that it drafts are permission-based, and each is tailored to a specific product, collection or storefront URL. It suits launches and seasonal offers, and it also covers segments, offers and copy.

**If the need is an email flow tied to a stage in the customer relationship,** choose `shopify-email-automations`. Welcome flows, cart or checkout recovery flows, post-purchase flows and win-back flows are all in scope. Plans are fitted to the merchant's storefront URL and consent rules, and they address triggers, eligibility, delays, exits and copy, among other elements.

**If several needs apply,** they map to more than one skill. For a seasonal sale on one collection, the profit comparison of a coupon against a bundle falls to the calculator, and the announcement email falls to the campaigns skill.